**Before requesting `offline_access` for Claude sign-in, is there any setup on the app itself?**

Yes, one step. Open the app's **Permissions** tab and turn on **Offline access** first, then add `offline_access` to your `scope` value. That scope gives your app a refresh token representing the other scopes in the same request. For example, `openid email offline_access` yields a refresh token representing `openid` and `email`.

The step is needed because an app created for signing in with Claude starts with three scopes turned on: `openid`, `email`, and `profile`. Those work without visiting the tab, while `offline_access` is not part of the starting set. Signing in with Claude is a Beta Service, so this behavior can change during the beta.